A good Claude Cowork prompt for a post-earnings model update spells out its steps. After describing the situation, such as a stock jumping 8% after hours and a PM meeting the next day, it lists:

- Pull the earnings release and call transcript from S&P
- Read my model in the folder and flag where my forecast was off
- Tell me which assumptions the transcript doesn't support
- Give me a brief I can take into Excel — cell refs, what to change, why

The model folder must be attached and the S&P Global connector enabled.